The `/customer-research` skill in Anthropic's customer-support plugin gives Claude five steps for handling contradictions between sources. Claude notes the contradiction explicitly, identifies which source is more authoritative or more recent, presents both perspectives with context, and recommends how to resolve the discrepancy. The fifth step applies when the answer is going to a customer: Claude uses the most conservative or cautious answer until the conflict is resolved.